`event.AsAny()` hands a streamed event to a Go type switch so that its concrete type can be identified. In the Claude API Go SDK, reading text from `client.Messages.NewStreaming` uses `AsAny()` at two levels. The event matches `anthropic.ContentBlockDeltaEvent`, then that event's `Delta.AsAny()` matches `anthropic.TextDelta`, whose `Text` field holds the chunk of text.

```go
event := stream.Current()
switch eventVariant := event.AsAny().(type) {
case anthropic.ContentBlockDeltaEvent:
    switch deltaVariant := eventVariant.Delta.AsAny().(type) {
    case anthropic.TextDelta:
        fmt.Print(deltaVariant.Text)
    }
}
```